**We use both github.com and a GitHub Enterprise server. What makes a GitHub org "connected" so that I can add its repos to a Claude Tag Bundle?**

The test depends on where the organization is hosted. On github.com, two things must be true: the organization has Claude's GitHub App installed, and it is connected in claude.ai. On GitHub Enterprise, the host itself has to be set up in claude.ai, and the organization must have that host's GitHub App installed. This matters because each entry that you add to a Bundle's repository lists must be in a connected GitHub organization. The rules apply to the Claude Tag API, in beta for Claude Enterprise organizations.